Emergent's platform relies on Claude for five core functions, according to Anthropic's case study: code generation, multi-agent orchestration, autonomous debugging, visual testing and architecture decisions. In the first of these, code generation, Claude produces complete applications that average 5,000+ lines. That code spans Python backends, JavaScript frontends and database schemas. The case study does not specify which Claude version Emergent uses.